To watch an agent's output arrive while the work is happening, a Claude Managed Agents client holds open an SSE connection to the session, which is the run that references a stored agent configuration. Output comes through as events, delivered in real time. Streaming is the main channel for this purpose, and the request that opens it, with the session ID filled into the path, is:

```
GET /v1/sessions/{id}/events/stream
```